A bookkeeper at a payments startup asked for a file that splits some grouped ledger entries back into their parts, and the file arrived with no rows in it.

The report he wanted is Rollup Breakdown, whose `exportFormat` is `ROLLUP_BREAKDOWN`. According to the tres-report-create skill in the TRES Finance plugin for Claude Code, it is triggered through the `transaction` GraphQL query and requires `identifier_In: [String]`, the list of rollup parent hashes to decompose. When that parameter is left out, the report is empty.

The fix is to pass the hashes as a variable typed `[String]`, not `[ID]`:

```graphql
query($identifier_In: [String], $exportFormat: String, $exportName: String,
      $currency: String, $outputFormat: ReportOutputFormat) {
  transaction(identifier_In: $identifier_In, exportFormat: $exportFormat,
              exportName: $exportName, currency: $currency, outputFormat: $outputFormat) {
    results { id }
    totalCount
  }
}
```